**Q: I've been using Cowork in Claude (third-party), and it kept notes there. Do I have to copy them by hand to get them into my Claude memory?**

Not necessarily. Claude Desktop v4.4212.0 (2026-10-29) added Cowork's notes to the import from Claude (third-party). Settings > Import shows the notes that Cowork kept there and can add them to your Claude memory.

Three conditions come with it. Device management must have turned it on, and no HIPAA restriction can apply. Adding the notes to your Claude memory also works only where memory import is available. If Settings > Import shows no notes, check the first two conditions with whoever manages your device.